At a manufacturer with several Slack workspaces, Anders pinned an AWS role to the subject of the public channel `#plant-metrics`, assuming that only Claude in that channel could ever use it. The channel has since been shared across workspaces inside the company's Enterprise Grid.

His assumption no longer holds. In Claude Tag, an agent is Claude's identity in a Slack channel, and a trust policy can pin a role to one agent with `StringEquals` on `identity.anthropic.com/agents:sub`. After a public channel is shared inside the Enterprise Grid, other sessions can use its agent ID, such as sessions in other public channels shared the same way. A rule pinned to that agent's subject accepts tokens from all of them.

Anders should judge the role's permissions with all those sessions in mind. Sharing can also change a channel's agent ID, in which case the policy needs updating.